# Spot the bugs: one request body, three mistakes

A travel-planning assistant on the Claude API received a signed `compaction` block (a summary) from on-demand compaction, beta `compact-2026-09-04`. The summary covered `u1, a1, u2`, where a `role: "system"` message between `u1` and `a1` had told the assistant to quote prices in euros. Turn `a2` arrived afterward and is kept, and `u3` is the new user turn. This Python code builds the request that adopts the block:

```python
euros = {"role": "system", "content": "Quote prices in euros."}
messages = [
    {"role": "assistant", "content": [block]},
    u2,
    euros,
    a2,
    u3,
]
```

Elsewhere, a wrapper adds `context_management` to every request, including those that carry `compaction`.

**Mistake 1: `u2` is back.** It was summarized, so it must go. The API can accept the request anyway, which makes this bug quiet. The model reads the content twice, as summary and then verbatim, and on a model with preserved thinking the thinking in and after re-sent messages becomes invalid. Removal is the client's job.

**Mistake 2: `euros` is misplaced.** Repeating it is right, since text instructions from summarized `role: "system"` messages stop applying at adoption. A system message between the block and the kept turns breaks those turns' thinking, however. It goes directly after the new `user` turn of this first adopting request and stays there later.

**Mistake 3: the wrapper.** `compaction` and `context_management` must never share a request.

```python
messages = [
    {"role": "assistant", "content": [block]},
    a2,
    u3,
    euros,
]
```